**Why a meeting transcript needs different permissions than a file**

Priya, an identity administrator, is reviewing what Claude could open in her company's Microsoft tenant. She sees that one tool reads documents, mail and transcripts alike, and she can't find a single permission for it.

That tool is `read_resource` in the Microsoft 365 connector, Anthropic's hosted integration between Claude and Outlook, SharePoint, OneDrive and Teams. For work or school accounts, the Microsoft Graph permission it uses depends on the item being read:

- Files: `Files.Read.All`
- SharePoint pages: `Sites.Read.All`
- Email: `Mail.Read`, or `Mail.Read.Shared` for shared mailboxes
- Calendar events: `Calendars.Read`, or `Calendars.Read.Shared` for shared calendars
- Teams chats: `Chat.Read`
- Teams channels: `ChannelMessage.Read.All`
- Meeting transcripts: both `OnlineMeetings.Read` and `OnlineMeetingTranscript.Read.All`

Transcripts are the one case that takes two permissions together. The permissions are delegated, so each user reaches only content they can already access.